**Q: I wrote `AsyncTools: true` when starting a session and that's clearly the wrong shape. What does the Go SDK expect?**

It expects a union value. In Claude Managed Agents, you turn async tools on at session creation through the `AsyncTools` field of `anthropic.BetaSessionNewParams`. Its type is `anthropic.BetaManagedAgentsSessionAsyncToolsParamsUnion`, and you enable the feature by pointing `OfEnabled` at an empty params struct:

```go
session, err := client.Beta.Sessions.New(ctx, anthropic.BetaSessionNewParams{
    Agent: anthropic.BetaSessionNewParamsAgentUnion{
        OfString: anthropic.String(agent.ID),
    },
    EnvironmentID: environment.ID,
    AsyncTools: anthropic.BetaManagedAgentsSessionAsyncToolsParamsUnion{
        OfEnabled: &anthropic.BetaManagedAgentsSessionAsyncToolsEnabledParams{},
    },
})
if err != nil {
    panic(err)
}
```

The empty braces are intentional, because choosing the `OfEnabled` variant is what switches async tools on. The setting travels with `client.Beta.Sessions.New`, in the same params as `Agent` and `EnvironmentID`.